# Code review: collecting `rate_limit_id` values for workspace overrides

This shell script gathers identifiers from the Claude API's `GET /v1/organizations/rate_limits` endpoint (beta organization API) so that a later step can set a workspace's rate-limit overrides.

```bash
curl "https://api.anthropic.com/v1/organizations/rate_limits?limit=5" \
    -H 'anthropic-version: 2026-10-21' \
    -H "Authorization: Bearer $ANTHROPIC_API_KEY" \
  | jq -r '.data[].group.id' > rate_limit_ids.txt
```

**Blocking: wrong identifier.** Each element of `data` is a `BetaOrganizationRateLimit` entry, one per rate-limit group, with the fields `type` (always `"rate_limit"`), `id`, `group`, `limits` and `models`. The script extracts `group.id`, which identifies the group itself. Workspace overrides for a group need the entry's own top-level `id`, passed as `rate_limit_id`.

**Blocking: truncated results.** The response also contains `next_page`, and the script ignores it. With `limit=5`, an organization with more than five entries loses the rest. One fix is to pass the `next_page` cursor as the `page` query parameter until `next_page` comes back `null`. The simpler fix is to omit `limit`, which returns all matching entries at once.

**Caution: reuse of the file.** An entry's `id` is stable within its organization, so saving it for later runs against the same organization is sound. It differs between organizations, so the file must be regenerated for each one.

Suggested revision:

```bash
curl https://api.anthropic.com/v1/organizations/rate_limits \
    -H 'anthropic-version: 2026-10-21' \
    -H "Authorization: Bearer $ANTHROPIC_API_KEY" \
  | jq -r '.data[].id' > rate_limit_ids.txt
```